A research analyst, Hollis, has built an interactive report with Claude Code, and the embedded charts and data have pushed the page to about 28 MiB. He remembers a ceiling in the low twenties and assumes he must cut content before he can publish it.

On Claude Code 2.1.352 he doesn't have to. That release changed the Artifact tool, which publishes pages and files, so that it accepts pages and files of up to 32 MiB. The previous limit was 23 MiB. At 28 MiB, Hollis's report would have exceeded the old limit but fits within the new one. A cap still exists, however: a page or file larger than 32 MiB is beyond what the Artifact tool publishes under this version, so a report that keeps growing will need trimming at that point.